`client_name` is a field in a Client ID Metadata Document (CIMD), the document that an authorization server fetches from Claude's `client_id` URL to read its registration details. The field should not be used on the consent screen to say which app is asking for access, because the document is self-asserted. An authorization server for a Claude connector should display the host of the `client_id` URL as the requesting app instead.